A developer on an airline's rebooking system added Anthropic's main Java library to his build and now wants to point it at Claude running under the company's Azure account. He suspects a dependency is missing.

Java projects that use Claude in Microsoft Foundry need two artifacts from the `com.anthropic` group: `anthropic-java` and `anthropic-java-foundry`, both at version 3.27.0. In Gradle:

```kotlin
implementation("com.anthropic:anthropic-java:3.27.0")
implementation("com.anthropic:anthropic-java-foundry:3.27.0")
```

A Maven build declares the same pair:

```xml
<dependency>
    <groupId>com.anthropic</groupId>
    <artifactId>anthropic-java</artifactId>
    <version>3.27.0</version>
</dependency>
<dependency>
    <groupId>com.anthropic</groupId>
    <artifactId>anthropic-java-foundry</artifactId>
    <version>3.27.0</version>
</dependency>
```

If the rebooking system authenticates with Microsoft Entra ID, he adds a third dependency, the Azure Identity library `com.azure:azure-identity`, at the latest version on Maven Central.